**Q: Is `x-mcp-header` a tools-only thing, or does it work for event subscriptions too?**

It works for events as well. Under SEP-3415, the MCP Events extension proposal created 2026-10-05 (protocol revision `2026-07-28` and later), each event type has an `inputSchema`, the JSON Schema for its valid subscription arguments. A property in that schema MAY carry an `x-mcp-header` annotation, just as it can on tools. The annotation mirrors that subscription argument into an HTTP header.

It is applied per property and is optional, so an event type may annotate some properties or none. Clients see the annotation in the `inputSchema` that the server returns for the event type from `events/list`.